It is the first of the month, and Tomás, the engineer who looks after his game studio's operations repository, sees that the record of who got paged still holds all of last month's decisions. He wonders whether to keep adding to it or begin again.

Anthropic's On-Call Kit, the reference implementation in anthropics/oncall-kit, rotates its paging log monthly. The paging log is the file where Claude records each page or no-page decision. At rotation, the current file moves to a dated path and a fresh `paging-log.md` is started:

```
paging-log/{{YYYY-MM}}.md
```

The placeholder `{{YYYY-MM}}` stands for the year and month, which also appear in the log's title. Inside the file, entries are appended newest first, so the most recent decision is the first entry Tomás reads. Earlier months stay available in the `paging-log/` directory.